**Q: I noticed a Zoom RTMS status name containing "SROUCE". Is it really written like that in the Zoom plugin's reference, or did someone on my team mistype it?**

It really is written that way. The RTMS data-types reference in the partner-built Zoom plugin for Claude gives code 43 as `STATUS_INVALID_MEDIA_TRANSCRIPT_SROUCE_LANGUAGE`, and describes it as an invalid transcript source language.

Code 43 is the last entry in that reference's `RTMS_STATUS_CODE` table of success and error codes. The three codes before it are:

- 40 `STATUS_INVALID_RTMS_SESSION_ID`, an invalid RTMS session ID
- 41 `STATUS_INVALID_CLIENT_READY_ACK`, an invalid client ready ack
- 42 `STATUS_INVALID_EVENT_SUBSCRIBE`, an invalid event subscription payload